**Can a developer on my team run the EFS storage scripts with their own login, or does it have to be an admin?** *We use the Go SDK.*

The account must have the admin role. Every Admin API request for customer-owned storage in Enterprise Frontier Safeguards (EFS, in beta) uses an access token with the `org:admin` scope, and the account behind that token has to be an admin. This holds for Go and for the other Anthropic SDKs. Put the token in the `ANTHROPIC_AUTH_TOKEN` environment variable and unset `ANTHROPIC_API_KEY`. Expect to replace the token during the work: it is short-lived, and when a request returns a 401 error, you get a new one.